If follow-up requests to Claude arrive twenty minutes apart, stored prompt content must stay valid longer than five minutes to be reused. That calls for paying 2x base input up front, a cost recovered after two reads, which is the 1-hour cache write in prompt caching. When follow-ups come within moments, paying 1.25x is enough and one read already saves money, which is the 5-minute cache write. In either case the cache read carries the duration of the write before it.